When a trial has no DSMB (data and safety monitoring board), someone else has to evaluate its stopping rules. The person given that job can also unblind in an emergency, decide on dosing, judge the causality of serious adverse events under review, field questions about the protocol and help with safety reports, all as part of safety oversight. Under the Section 10.5 guidance in Anthropic's clinical-trial-protocol skill, this is the medical monitor, a role included in the protocol only where applicable.